**Claude refused halfway through a research turn that ran a few tools. How much of its earlier writing carries over to the replacement model?**

It depends on where the tool results sit. With Resumable Messages on the Claude API (beta, header `resumption-2026-10-08`), another model can take over a refused turn, either through a retry with the resumption token or through server-side fallback. That model sees a piece of text from the refused output only if a tool result comes after it.

Suppose the refused output holds a search plan, a tool call, the tool result, and then two paragraphs of findings. The plan is visible to the new model because a result follows it. The findings have no tool result behind them, so the new model doesn't see them.